**I already have a session's ID. Do I really have to list every session and filter just to get its title?**

You don't. The TypeScript Agent SDK provides `getSessionInfo()`, which reads the metadata of one session by its UUID without scanning the full project directory:

```typescript
function getSessionInfo(
  sessionId: string,
  options?: GetSessionInfoOptions
): Promise<SDKSessionInfo | undefined>;
```

The result is an `SDKSessionInfo` object, the same metadata type that `listSessions()` returns, and its `summary` field holds the display title. When the session isn't found, the promise resolves to `undefined`, so check the result before reading from it. Pass `options.dir` to give the project directory path; if you leave it out, the function searches all project directories.